`TRACEPARENT` is a W3C environment variable that Claude Code began passing to Bash tool subprocesses, as reported for versions 2.1.97 (April 8, 2026) and 2.1.98 (April 9, 2026). The subprocesses received it when OTEL (OpenTelemetry) tracing was enabled. Its effect was that spans from child processes were correctly parented to Claude Code's own trace tree.